`computer_toolset_20260801` is Claude's computer use toolset, a group of member tools declared together. It follows standard tool use pricing. Declaring it with its default members adds about 4,500 input tokens to a request: about 4,590 on Claude Sonnet 5 and about 4,520 on the other supported models. That overhead covers the member tool definitions and the tool use system prompt. Turning off the `zoom` member through `configs` removes about 410 of those tokens.